# Troubleshooting: token counting on Amazon Bedrock with the Anthropic Go SDK

**Symptom: token counting does not work on a Bedrock client.**
Check the SDK version first. Support arrived in anthropic-sdk-go 2.23.0 (2026-12-16). That release made `Messages.CountTokens` and `Beta.Messages.CountTokens` work on a client built with `bedrock.WithConfig` or `bedrock.WithLoadDefaultConfig`. Both methods call Amazon Bedrock's CountTokens API.

**Symptom: the AWS identity lacks permission.**
AWS asks for two IAM (Identity and Access Management) permissions, and the second is easy to overlook on a program that only counts:

```
bedrock:CountTokens
bedrock:InvokeModel
```

**Symptom: Bedrock answers 400.**
As of the 2.23.0 release, Bedrock counted tokens for some models only, and it identified them by foundation model ID. Two kinds of request drew a 400:

- a request for any model outside the supported set;
- a request that used a `us.` inference profile ID.

If the program passes an ID that starts with `us.`, change the counting call to the foundation model ID. A 400 that persists after that change can mean that Bedrock does not count tokens for the model.

**Symptom: the user profile ID is missing from the counting request.**
This is expected. Token counting requests on the Bedrock client leave the user profile ID out.

**Related AWS changes in the same version.**
Version 2.23.0 added `AWSCredentials` to `aws.ClientConfig`, which lets a program sign requests with AWS credentials that it has already loaded. It also added IAM user and root user caller types for Amazon Bedrock.